# Lab exercise: try out a newly scoped key on the Activity Feed

**Goal.** Send one request to the Compliance API, Anthropic's interface for audit and governance data about Claude usage, and identify the parts of the reply.

**Setup.** Your organization must be one that holds a Compliance Access Key or an Admin API key, because those organizations send traffic to `https://api.anthropic.com` and authenticate through `x-api-key`. The key needs the `read:compliance_activities` scope. Any key with that scope may call the Activity Feed, the stream of organization events served at `GET /v1/compliance/activities`.

**Step 1.** Ask for a single record, which will be the latest event:

```bash
curl --fail-with-body -sS \
  "https://api.anthropic.com/v1/compliance/activities?limit=1" \
  -H "x-api-key: $ANTHROPIC_COMPLIANCE_ACCESS_KEY" \
  -H "anthropic-version: 2026-10-21"
```

Note the path prefix and the version header. Each Compliance API endpoint begins with `/v1/compliance/`, and each request includes `anthropic-version`.

**Step 2.** Locate the four top-level fields of the JSON object: `data`, `has_more`, `first_id`, and `last_id`. The `data` field is an array of `Activity` records.

**Step 3.** Check the record's `type`. If the newest event is someone starting a chat, the value is `claude_chat_created`, and `claude_chat_id` holds an identifier beginning with `claude_chat_`. Compare your record against this checklist, taken from a sample chat-creation event:

- `id`, prefixed with `activity_`
- `created_at`, for instance `2026-04-10T08:09:10Z`
- `organization_id` and `organization_uuid`, both present
- `claude_project_id`
- `actor`, whose `type` is `user_actor` and which contains `email_address`, `user_id`, `ip_address`, and `user_agent`

**Check your understanding.** In the sample response, `first_id` and `last_id` have the same value. The page holds one record, so both fields carry that record's `id`, while `has_more` is `true`.